**Q: I've been sending every Claude for Government problem to our IT help desk, including when I ran out of allowance. Is that the right place?**

Only for some of them. The contact depends on the kind of problem.

Your **organization's owner** handles questions about your access or your allowance. Running out of allowance belongs here. So does signing in to Claude Desktop and finding the model picker empty, where you ask the owner to check your access, and so does a connector, plugin, or skill that you expected but can't find.

Your **IT help desk** handles the Claude Desktop app itself. If something in the app isn't working, they may ask for a diagnostic report, which you make from the Help menu under Troubleshooting.